A code review assistant built on the Claude Messages API may need "Be concise" from the first turn and a type annotation rule only after several turns. Both can go in one request. Whatever should hold for the whole conversation belongs in the top-level `system` field. An instruction that becomes relevant later, or one to be added while keeping the prompt cache's existing prefix valid, belongs in a `role: "system"` entry in `messages`, known as a mid-conversation system message and supported on models such as Claude Opus 5.6.